**Quotes from PDFs, uploads and search results**

An app's reference material may arrive in several forms: a plain-text policy, a warranty saved as a PDF, a file already uploaded through the Files API, or the hits from a search the app performed, passed to Claude in search result blocks. In each of these cases the Claude API can return an answer with quotes and the place each quote was found. The feature that covers all four is citations. It depends on text being present, which rules out a PDF that is only a scan with no text in it.